A chief of staff hands the legal team an AI vendor's contract package and asks for one review that covers the data processing agreement (DPA), approves an unusual term and judges how secure the vendor is.

The `vendor-ai-review` skill in Anthropic's claude-for-legal repository states that it does none of those three things. It doesn't review the DPA provisions of the same agreement; for that it points to a separate command, if that plugin is installed:

```
/privacy-legal:dpa-review
```

It doesn't decide whether to accept terms outside the fallbacks, the backup positions in the team's configuration. It routes those per the escalation table in `~/.claude/plugins/config/claude-for-legal/ai-governance-legal/CLAUDE.md`. It also doesn't evaluate vendor security posture beyond what is in the agreement, which it calls a security team function. The request therefore splits among the DPA review, the escalation route and the security team.